The default fast mode rate limit covers Claude Fable 5.2, Claude Mythos 5.2, and Claude Opus 5.5, and it applies in the Start, Build, and Scale usage tiers of Claude Platform. Organizations in those tiers do not need to request access to fast mode, the option for higher output tokens per second, for these three models. An organization in the Evaluation tier can use fast mode with them once it moves to Start, Build, or Scale.